**Which signals should drive the colored dot?**

A city transit planner's tool puts a gray, green, amber or black dot beside each timetable analysis. Its developer currently guesses the color from how recently any message arrived.

Guessing isn't needed in Claude Managed Agents (beta), where each analysis is a workflow run, the execution of a multi-agent program that the session's agent wrote. Four event types give a run's state: `workflow_run.created`, `workflow_run.status_running`, `workflow_run.status_idle` and `workflow_run.status_ended`. The tool maps them to its dots. A run that was created but has no status event yet hasn't started running, so it stays gray.

Green has one caveat. After a `user.interrupt`, a run may have paused while its events still show it as running. The tool can mark green dots as uncertain once the planner has interrupted the session.